**How to read rate-limit headers with the Claude API PHP SDK**

An application that needs HTTP response headers, such as the rate-limit values, calls the method through `->raw`, which returns the HTTP response. The PHP SDK has no `withRawResponse()` method, so `->raw` is the route to take.

1. Insert `->raw` after the resource: `$client->messages->raw->create(...)`.
2. Pass one array. Raw methods do not take named arguments, although the keys are the usual camelCase names, such as `maxTokens`.
3. Read each header with `getHeaderLine()`.
4. Call `parse()` to get the result that the ordinary call would have returned.

```php
use Anthropic\Client;

$client = new Client();

$response = $client->messages->raw->create([
    'model' => 'claude-opus-5-6',
    'maxTokens' => 1024,
    'messages' => [['role' => 'user', 'content' => 'Hello']],
]);

echo $response->getHeaderLine('anthropic-ratelimit-requests-remaining'), "\n";
echo $response->getHeaderLine('anthropic-ratelimit-tokens-reset'), "\n";
$message = $response->parse();
```

Beta calls follow the same pattern. Use `$client->beta->messages->raw` and add `'betas'` as one more key in the array.

When the call fails with an error, the headers are read from the exception instead. Look at `$e->response` on the caught exception `$e`.

Keep retries in mind when handling timeouts. The SDK retries an attempt that timed out, so the `Anthropic\Core\Exceptions\APIConnectionException` can arrive as late as the timeout times (`maxRetries` + 1), plus backoff. The `maxRetries` value is set in `requestOptions:`, on the client or on a single request, and is 2 unless changed.